**Q: Writing a thin wrapper over the Claude Admin API's workspace member calls in Python. Can all four share a `(workspace, user)` signature and pass it straight through?**

Not straight through, since the leading positional argument differs. `add` and `list` start with the workspace ID, while `update` and `remove` start with the user ID and take `workspace_id` as a keyword:

```python
client = anthropic.Anthropic()
members = client.organization.workspaces.members
workspace = "wrkspc_01JwQvzr7rXLA5AGx3HKfFUJ"
user = "user_01WxYzAbCdEfGhJkMnPqRsTu"

members.add(workspace, user_id=user, workspace_role="workspace_developer")
members.list(workspace, limit=10)
members.update(user, workspace_id=workspace, workspace_role="workspace_admin")
members.remove(user, workspace_id=workspace)
```

Have your wrapper swap the order for the last two. In a Claude Console organization, `add`, `update` and `remove` are sent with an access token from `ANTHROPIC_AUTH_TOKEN`, and `ANTHROPIC_API_KEY` must be unset, because the SDK prefers the key when both are present.